**`"$defaults"` in `autoMode` arrays**

`"$defaults"` is a literal string that adds your rules to the built-in rules of Claude Code's auto mode classifier. Include it in every `autoMode` array you set in user or managed settings. If it is omitted, your rules can replace the built-in ones. This example keeps the built-in `soft_deny` rules and adds one against `terraform apply`, which an explicit user request can override:

```json
{
  "autoMode": {
    "soft_deny": ["$defaults", "Never run terraform apply"]
  }
}
```